The assistant-ui Managed Agents quickstart in Anthropic's claude-quickstarts repository exposes these server routes:

- `/api/sessions` lists, creates and archives against `/v1/sessions`.
- `/api/sessions/{id}/events` replays history from `/v1/sessions/{id}/events`.
- `/api/sessions/{id}/stream` is the SSE (server-sent events) connection to the session event stream, and it opens first.
- `/api/sessions/{id}/messages` sends `user.message`.
- `/api/sessions/{id}/confirm` sends `user.tool_confirmation`.
- `/api/sessions/{id}/files` uploads through the Files API plus `resources.add`.